Devin wrote a script that adds a "run the migration tests" step to every plan Claude proposes. The script returns the edited text as replacement input, yet the plan shown for approval never contains his extra step.

His script is a Claude Code `PreToolUse` hook on `ExitPlanMode`, the tool that presents a plan for approval before Claude leaves plan mode. For most tools, a hook alters a call by returning `updatedInput`, but this tool has a limit. Claude writes the plan to a file first. When the hook's `tool_input` has a `planFilePath` field, Claude Code re-reads that file after the hooks run and ignores the plan content and path in `updatedInput`.

The fix is to edit the file. Devin's hook should read `planFilePath` from `tool_input`, open that file, and write the testing step into it. Claude Code then picks up the change when it re-reads the file.